A kiosk software engineer is writing validation for requests in which Claude keeps a key pressed. He has two questions: is the time given in seconds or milliseconds, and how long can one press last?

In the Claude Messages API, that request's input is `ComputerHoldKeyInput`, used by the `hold_key` action of the `computer` toolset. It has two fields. `text` is a string naming the key or key combination to hold. `duration` is a number giving how long to hold it, measured in seconds, with a maximum of 300.

```json
{ "text": "Down", "duration": 10 }
```

This input holds the Down key for ten seconds. The ceiling of 300 seconds equals five minutes, so a `duration` of 300 is within the limit and 301 exceeds it. His validator should treat the value as seconds when converting it for a timer.